`/critique` is the design feedback command in Anthropic's Design plugin, part of the `anthropics/knowledge-work-plugins` repository. It is invoked with:

```
/critique
```

The user shares a Figma link, a screenshot or a description of the design. In return, the command gives structured feedback on four aspects: usability, visual hierarchy, consistency and accessibility. It works without integrations, and when the Figma MCP, the connector to Figma, is attached, it can pull designs directly.